**I'm writing a runbook for our Organization Admin. What's the click path through "Connect storage" for an EFS bucket on S3?**

For Enterprise Frontier Safeguards (EFS, in beta) customer-owned storage, the Claude Console's **Connect storage** dialog runs as follows:

1. Select **Amazon S3** and click **Continue**.
2. Enter the AWS account ID and AWS region where the bucket will be created, and fill in **New bucket name**. Don't use the name of a bucket that you already own.
3. Under **Create in AWS**, select **CloudFormation**, **Terraform**, or **Your own tooling**, then create the resources in AWS. If this step's file has already been run, go straight to the next step.
4. Click **Test setup**. Anthropic checks the bucket, its key, and the roles for Sealed Safety Data, and lists anything to fix.